**Question: CORS test for the copilot-kit-ag-ui demo?**

Send an `OPTIONS` request that includes an `Origin` header and look at the response headers. This is the probe given by `verify`, the Claude Code skill bundled with the copilot-kit-ag-ui demo in Anthropic's claude-quickstarts repository. The expected behavior applies when `ALLOWED_ORIGINS` is set. In that case an allowed origin is echoed back in `Access-Control-Allow-Origin`, while any other origin receives no such header. Trying one allowed origin and one that isn't allowed shows both outcomes. The check is among the probes that work on a server started with placeholder credentials, so no real Anthropic key is needed.